**Why the counts look wrong: two surprises in Claude Admin API list calls**

An inventory script written with the Python SDK can report more rows than its author expected in one place and fewer in another. The two effects have separate causes.

**More members than `limit`.** This loop prints the whole organization, even when it has far more than ten people:

```python
import anthropic

client = anthropic.Anthropic()
for user in client.organization.users.list(limit=10):
    print(f"{user.id}: {user.email} ({user.role})")
```

Nothing is broken. Each member arrives with an `id`, an `email` and a `role`, and iteration requests further pages as the loop needs them. The `limit` argument controls how many records come back per page and puts no cap on the total. Lists of invites, workspace members and API keys behave the same way. A script that wants only a fixed number of rows has to stop the loop itself.

**Fewer keys than exist.** A script that visits every workspace in turn with the following call can still miss keys:

```python
api_keys = client.organization.api_keys.list(
    limit=10, status="active", workspace_id="wrkspc_01JwQvzr7rXLA5AGx3HKfFUJ"
)
```

The explanation lies in each key's `scope` field, which states where the key can work. A key limited to a single workspace has `{"type": "workspace", "workspace_id": "wrkspc_..."}`. A key with `{"type": "organization"}` can work in several workspaces, and no `workspace_id` filter ever returns it. Passing the default workspace's ID does not help, since that yields only the keys scoped to the default workspace.

**Fix.** Drop `workspace_id` from the call. The unfiltered list contains every Developer API key that the calling credential can list, organization-scoped keys among them.